Every twenty turns, an interior-design assistant on Claude Fable 5.1 boils a client's conversation about fabrics, measurements and paint down to a short summary. Its developer chose that early trigger because resending a long history looked expensive.

The cost picture depends on the prompt cache. On Claude Fable 5.1, a token read from the cache costs $0.25 USD per million tokens, which is 2.5 percent of the model's input price. That number belongs to this model alone, because cache read prices differ by model.

Replacing history with a summary is called compaction. With cache reads priced this low, compacting early to save money can be the wrong trade-off between cost and intelligence. The developer should experiment with later compaction points, for example at forty and eighty turns, and compare the bill and the quality of the design advice at each.